The exam-forecast skill in the claude-for-legal law-student plugin distinguishes between patterns that carry across a professor's courses and patterns that do not. According to the skill, when the past exams come from different courses taught by the same professor, question style and the ratio of policy to doctrine transfer. Subject-specific patterns do not transfer, so they cannot be read from one course's exams into another's.